**Sorting release entries by kind: preview, beta, correction, documentation, new setting**

Entries about the Claude Platform call for different responses depending on what kind of change they report. Five from July 2026 illustrate the range.

*A research preview gaining models.* On July 10, 2026, Dreams, a research preview feature, added support for Claude Fable 5 and Claude Sonnet 5. The entry widened the model list, and the feature kept its research preview label.

*A beta for one type of organization.* On July 14, 2026, the Admin API began managing people in Claude Enterprise (claude.ai) organizations, in beta for all of them. Administrators could list members, find them by email address, change roles, remove members, send and withdraw invites, manage groups and group membership, and read custom roles.

*A correction.* The July 15, 2026 entry on mid-conversation system messages fixed earlier availability notes. It named three models (Claude Fable 5, Claude Mythos 5 and Claude Opus 4.8) and three platforms (the Claude API, Claude in Amazon Bedrock and Claude Models on Google Cloud (Google managed)), and said no beta header was required.

*A documentation expansion.* Also on July 10, 2026, the Access Transparency material on `cmek_preserve` events, which record content preservation, gained a filter example, an example event payload and two preservation reason codes: `policy_violation_investigation` and `csae_report`. It clarified that an event is written for preservations started by a human reviewer and for those started by an automated safety pipeline.

*A new setting.* On July 22, 2026, Claude Managed Agents let developers set an effort level on an agent's model configuration. Using it takes a code change: pass `effort` inside the `model` object when creating the agent.